A warehouse-inventory agent calls a stock-lookup tool many times per session. Its developer splits the history at a fixed count to summarize the older part, and the Claude API sometimes rejects the request.

The cut is landing between a tool call and its result. In keep-tail compaction (beta, select models, header `compact-2026-09-04`), messages before a chosen cut point are summarized and messages from the cut on are resent verbatim. If the messages in the compaction request end in an `assistant` turn whose tool call has no result yet, the API rejects that request.

Put the cut where no tool call is left open, so each call and its result sit on the same side. For the stock lookup, either both the call and its result go into the request with `"compaction": {"type": "summarize"}`, or both stay among the kept turns.